**Questions about software in Anthropic's Consumer Terms of Service, as changed on April 15, 2024**

**Can Anthropic update its software automatically?**
Under the Consumer Terms of Service that took effect April 15, 2024, it may. That revision clarified the terms about software updates, and one of the points it made clear was that Anthropic may offer automatic updates to its software. The purpose Anthropic gave was to ensure that users have access to the latest version.

**Might Anthropic's software contain open source code?**
Yes. The April 15, 2024 terms clarified that Anthropic's software may include open source software. They also described how the license terms of that open source software interact with the Consumer Terms of Service.

**Were these the only changes in that revision?**
Software updates and open source were two of the four key changes that Anthropic highlighted. The remaining two were enhanced clarity in the terms and an updated definition of "Providers", a defined term for certain parties connected to Anthropic.

**Why did Anthropic revisit the terms?**
When it announced the April 15, 2024 changes, Anthropic explained that it reviews its terms and policies with the aim of providing its users the highest level of protection and clarity.